**Onboarding a new workspace to an existing telemetry export**

To check which workspaces a telemetry destination on Claude Platform on AWS has, call `GET /v1/organizations/telemetry_destinations/{id}/workspaces` with the account-scoped permission `ListAccountTelemetryDestinationWorkspaces`. If the destination's **Workspaces** option is **Selected**, a `POST` to `/v1/organizations/telemetry_destinations/{id}/workspaces/{workspace_id}` attaches the new workspace and requires `AddTelemetryDestinationWorkspace`. A `DELETE` on that same path detaches it and requires `RemoveTelemetryDestinationWorkspace`. Those two permissions concern the workspace in the path and do not work for destinations with another setting.